# Design Note: Where Two Teams Store Their Custom Agent Skills

**Context.** A reporting team and a forecasting team each upload custom Agent Skills (folders of instructions, scripts, and resources) through the Claude Skills API. Neither team wants the other's scripts to delete its Skills by accident.

**Rejected: scoping by user or session.** Custom Skills have no such scope. They aren't tied to an end user, a conversation, or a session, and any API key that can reach a workspace can read, use, and delete all custom Skills uploaded to it.

**Rejected: the Default Workspace.** It is usable by every service account and by every user whose organization role allows API access, on top of any workspace they have been added to. Both teams could reach Skills stored there.

**Chosen: one workspace per team.** Each team's Skills live in a dedicated workspace, and they are accessed only with keys scoped to that workspace.

**If the deployment moves to a cloud platform.** On the two platforms below, the provider's IAM (identity and access management) controls access to workspaces, so the design needs a second look.

On Claude Platform on AWS, an IAM policy can name a specific workspace and grant or deny access to it. The forecasting team could be granted its own workspace and denied the reporting workspace.

On Claude Models on Google Cloud (Anthropic managed), an IAM role covers every workspace in the Google Cloud project. Two team workspaces in the same project would place no limit on who can read, use, or manage their resources, so this design would not separate the teams within one project.